# Which request tests a telemetry destination on which platform

The beta Test a Telemetry Destination endpoint, `POST /v1/organizations/telemetry_destinations/{destination_id}/test`, belongs to the organization part of the Claude API. That path stays the same across platforms, while the host, the prefix and the authentication differ. This guide covers the two cloud variants.

**Claude Platform on AWS.** Sign the request with AWS SigV4, using a regional host. The call needs an access key pair, a session token in `x-amz-security-token`, and a workspace ID in `anthropic-workspace-id`:

```bash
curl https://aws-external-anthropic.$AWS_REGION.api.aws/v1/organizations/telemetry_destinations/$DESTINATION_ID/test \
    -X POST \
    -H 'anthropic-version: 2026-10-21' \
    --aws-sigv4 "aws:amz:$AWS_REGION:aws-external-anthropic" \
    --user "$AWS_ACCESS_KEY_ID:$AWS_SECRET_ACCESS_KEY" \
    -H "x-amz-security-token: $AWS_SESSION_TOKEN" \
    -H "anthropic-workspace-id: $ANTHROPIC_AWS_WORKSPACE_ID"
```

**Google Cloud, Anthropic managed.** Authenticate with an access token from `gcloud`. The host is `claude.googleapis.com`, and the endpoint's path follows a prefix that names the Google Cloud project and ends in `claudeOrganization/invoke`:

```bash
curl https://claude.googleapis.com/v1/projects/$ANTHROPIC_GOOGLE_CLOUD_PROJECT/locations/global/claudeOrganization/invoke/v1/organizations/telemetry_destinations/$DESTINATION_ID/test \
    -X POST \
    -H 'Content-Length: 0' \
    -H 'anthropic-version: 2026-10-21' \
    -H "Authorization: Bearer $(gcloud auth application-default print-access-token)"
```

The AWS address contains a region taken from `$AWS_REGION`, and the same region appears in the signing string. The Google Cloud address uses the location `global` and identifies the project through `$ANTHROPIC_GOOGLE_CLOUD_PROJECT`.

Both commands send `anthropic-version: 2026-10-21`. The endpoint lists that header as an optional string, next to a second optional header, `anthropic-beta`, which takes an array of AnthropicBeta values. Neither command above sets `anthropic-beta`.